**Meeting minutes: platform team planning for staff EFS**

*Topic.* We offer Enterprise Frontier Safeguards (EFS, beta) to customers on Claude Platform and want to link the existing organization our staff use, the internal organization, to the one that carries customer traffic.

**Item 1: freeze on the staff organization.** Wen proposed requesting zero data retention (ZDR) for it now to save time. Rejected. Until it is linked, three actions can each block the link: opening the Verification Portal (https://portal.anthropic.com) with it, accepting terms with it, and requesting ZDR for it. All three are on hold.

**Item 2: Cyber Verification Program.** Dara said the security team might apply next. Linking can rule out some of that program's access levels, and the link is permanent. *Action:* if the team plans to apply, Dara asks our Anthropic account team before anyone links.

**Item 3: agreements on file.** Nobody present knew whether we have a Business Associate Agreement (BAA) with Anthropic. Omar listed what would follow if we do:

- EFS is not currently available with a BAA on Amazon Bedrock or on Claude Models on Google Cloud (Google managed).
- If we have both a BAA and Legacy Zero Data Retention, EFS goes in a new organization.
- In that second case, nobody confirms that the current organization is free of protected health information (PHI). This applies in the Verification Portal and equally in conversations with the account team.

*Action:* Omar checks which agreements exist and reports back.

**Decision.** The link waits until items 2 and 3 are closed, and the item 1 freeze stays in place until the link is made.